**Questions about files in a Python browser toolset agent**

These answers concern the beta browser toolset in Anthropic's Python SDK, in which Claude works through a driver class you write.

*What does a constructor with uploads enabled look like?*

For a driver `MyBrowser` that implements `file_upload`, pass four options alongside the `backend`:

```python
from anthropic.tools.browser import BetaLocalFilePolicy

browser = MyBrowser(
    backend,
    configs={"file_upload": {"enabled": True}},
    confirm=make_confirm(),
    url_policy=url_policy,
    file_policy=BetaLocalFilePolicy(
        upload_roots=["/task/uploads"],
        download_dir="/task/downloads",
        expose_download_paths=False,
    ),
)
```

Both `make_confirm()` and `url_policy` are your own code. The first returns a callable that answers `True` to run a call or `False` to refuse it, and the second checks URLs given to `navigate`.

*Can I drop `confirm`?*

Not while `file_upload` is enabled. The constructor raises a configuration error without it.

*What should my driver report when a download breaks?*

Put a fixed phrase in the `error` field of the `download_failed` state change. Avoid `str(exc)` and similar, because exception messages can carry the URL or the path on disk.

*Who sets up `/task/downloads`?*

You do. Give it mode `0700` and a `noexec,nosuid,nodev` mount, and keep it away from any shell or file tool offered to Claude.

*May the agent open a file as soon as it arrives?*

Hold off until a person makes that call. The same applies to running it.

*Will Claude's state report show where the file was saved?*

With `expose_download_paths=False` it won't. Even when the option is true, `path` appears only for files inside the download directory.